**`inline-tools-2026-09-15`: by value or by reference**

`inline-tools-2026-09-15` turns on the mid-conversation tool changes beta in both of its forms: by reference, where a tool is named, and by value, where the `tool_addition` block carries the full definition. It applies on the Claude API, Claude Platform on AWS, Claude Models on Google Cloud (Anthropic managed) and Microsoft Foundry. During the beta, the computer use and browser use tools cannot be defined by value; they are declared in `tools` and added by reference. Claude Sonnet 5 is not supported. A by-value addition in Python:

```python
{"role": "system", "content": [
    {"type": "tool_addition", "tool": {"type": "tool_definition", "definition": {...}}},
]}
```